**Handling repeated sessions when polling for activity**

The same remote session will turn up more than once when a Claude Enterprise integration polls the Claude Compliance API's remote list with `order_by=updated_at`, since runs overlap and a session may be active mid-run. Treat each reappearance as a reason to download the transcript again, whether or not its `updated_at` moved, and store the most recent entry. Duplicates among sessions and among messages are both removed by comparing `id`. Each run continues, with unchanged parameters on every page, until `next_page` comes back `null`.